**Listing a subfolder in the manifest can change agent names**

Two agent files called `reviewer.md`, one in `agents/frontend/` and one in `agents/backend/`, each carry their subfolder in their name, which keeps them distinct in a Claude Enterprise Plugins API upload. The subfolder rule stops applying when the manifest names the file or the subfolder directly, so names deserve a recheck after such an edit to `.claude-plugin/plugin.json`. Commands under `commands/` work the same way. What is at stake is the uniqueness requirement: a shared name between two agents, or between two commands, breaks it.